**Progress tracking that does not assume an order**

Overlapping stages, a stage that was never declared, and a declared stage that never begins (even when the run completes) must all be handled by code following a workflow run, one execution of an agent-written program in the Claude Managed Agents beta. Stages, called phases, run singly, in listed order and at most once, without an API guarantee. IDs keep the tracker correct. Pair a `workflow_run.phase_ended` with its `workflow_run.phase_started` by comparing `phase_started_id` to the start's `id`. For the name, search `phases` in `workflow_run.created` using `workflow_run_phase_id`, which both events include.